**`--allow-account-switch` in Claude Code**

The `--allow-account-switch` flag lets a non-interactive Claude Code run carry on under your current sign-in. It applies when `claude -p`, which runs a query and then exits, is combined with `--resume` or `--continue` to pick up an earlier conversation and stops with a message containing `This session was started with`. Adding the flag lets that command continue.

```bash
claude -p --continue --allow-account-switch "query"
```

The flag requires Claude Code v2.1.341 or later.